**Auditing twenty thousand stored lab handouts**

Before term starts, a developer at an online chemistry school wants to check the details of 20,000 stored handouts one by one and remove duplicates. She has two worries: a surprise bill, and how fast the script may run.

The file operations cost nothing. On Claude Platform's Files API, uploading, downloading, listing, getting metadata and deleting are all free. Charges arise when file content is used in a Messages request, where it is priced as input tokens, and this audit makes no such requests.

Speed is the real constraint. File-related API calls are limited to approximately 500 requests per minute, so 20,000 individual metadata calls need about 40 minutes at that pace. The script should throttle itself below the limit. If the school regularly needs more throughput, it can request a higher limit from sales@anthropic.com.